**Mixing my own tool with web search in one request** *I have an `add` tool working in Go and now want Claude to search the web as well. The structs are different types, so how do they share a slice?*

They share it through a wrapper. Every element of `Tools:` in the Anthropic Go SDK is an `anthropic.ToolUnionParam`, a union struct with an `Of*` field for each kind of tool. Your custom `ToolParam` goes in `OfTool` as a pointer, in the form `anthropic.ToolUnionParam{OfTool: &t}`. An Anthropic-defined tool goes in the `Of*` field that matches it, which for this web search version is `OfWebSearchTool20260318`.

```go
// addTool is your anthropic.ToolParam
tools := []anthropic.ToolUnionParam{
    {OfTool: &addTool},
    {OfWebSearchTool20260318: &anthropic.WebSearchTool20260318Param{}},
}
```